**Do I need to chunk big tool results myself before they reach my agent? A database export can easily run to 300k characters.**

In Claude Managed Agents, a built-in mechanism has covered that case since May 19, 2026. From that date, outputs from `agent_toolset` and MCP tools that exceeded 100k characters, about 25k tokens, were automatically spilled to a file in the sandbox. A 300k-character export is well past that threshold.

The content was not lost. The model received a truncated preview together with the file path, and it could read the full output from that file. The trigger was the 100k-character size, and it applied to both kinds of tools, `agent_toolset` and MCP.